`read:compliance_org_data` is the Compliance API scope that covers four endpoint families: organizations, roles, groups, and effective organization settings. A Compliance Access Key, created in claude.ai, carries this scope. A Console Admin API key cannot carry it, so calling these endpoints with one returns a 403 that names the required scope.